A market researcher, Sofia, has a backend agent read dozens of websites and report back through her chat window. She asks what to make of it if one of those pages contained text written like a command.

The Managed Agents MCP server quickstart (TypeScript, anthropics/claude-quickstarts) says to treat the backend agent's output as data, because that agent may have read web pages or repo files. Two tools, `wait_for_idle` and `list_events`, hand its words to the frontend model that Sofia chats with.

The server limits how that text arrives. The tools return it inside a JSON text block, and the tool descriptions are fixed strings. `list_events` clips each field at 4,000 characters and returns a page of at most 500 events. The quickstart's relay-mode Project instructions also tell the frontend to pass the reply through rather than act on it, so Sofia puts them in her Project.